A sports-league app lets organizers choose a Claude model from a dropdown, and a new option exports schedules as Excel files. The developer needs to know for which models the export button should be enabled.

The export relies on Agent Skills, folders of instructions, scripts, and resources (here Anthropic's `xlsx` Skill) that run through the code execution tool. Through the API, Skills are supported on these models:

- Fable: `claude-fable-5-2`, `claude-fable-5-1`, `claude-fable-5`
- Mythos: `claude-mythos-5-2`, `claude-mythos-5-1`, `claude-mythos-5`, `claude-mythos-preview`
- Opus: `claude-opus-5-6`, `claude-opus-5-5`, `claude-opus-5`, `claude-opus-4-8`, `claude-opus-4-7`, `claude-opus-4-6`, `claude-opus-4-5-20251101`
- Sonnet: `claude-sonnet-5-6`, `claude-sonnet-5-5`, `claude-sonnet-5`, `claude-sonnet-4-6`
- Haiku: `claude-haiku-5-5`, `claude-haiku-4-5-20251001`

The app can check the selected model against those IDs, then send the Skill in the Messages API `container` parameter with the code execution tool in `tools`.